**Good latency from a load test that barely ran**

Healthy latency numbers can mislead when an MCP Inspector load test targets a call rate with `--load-rate` that the server cannot sustain. Slots missed while all workers are busy get dropped, so much of the intended traffic may never be sent. There are three remedies: allow more calls in flight through `--load-concurrency`, ask for a lower rate, or move to open loop mode (`--load-open-loop`). Unless `--quiet` is set, the Inspector flags the situation on stderr whenever the calls started fall below 90% of `plannedStarts`.